**A starting point and the terms attached to it**

To interpret a latency improvement on the Claude API, a reader needs the starting speed and the terms of the test. Logs supply the starting speed when they have it; otherwise the entry is marked "not measured yet", and timed runs capture it next to every change. The terms include what was in scope, which wait and percentile counted, the quality bar, the cost limit, the platform, and the place and time of the baseline measurement. They appear under "Today's speed" and "What was assumed" respectively.